An insurance-quote form needs well-formed data from Claude, and its developer's trick is to force a tool call and read the arguments. With extended thinking turned on, that Claude API request returns a 400 error.

Extended thinking, which is deprecated, accepts only two `tool_choice` values: `auto` and `none` work, while `any` and `tool` return a 400 error. Adaptive thinking also works with `auto` and `none`. It accepts `any` and `tool` too, except on models that don't support forced tool use, but the response then has no thinking block.

Since the goal is a predictable shape rather than a forced call, different features fit. To guarantee the shape of a tool's input or of the answer, use strict tool use or structured outputs. The form can leave `tool_choice` at `auto`, say in the prompt when to call the tool, and let Claude think first.